Developers building a DataHub connector with Claude's DataHub Skills plugin have a slash command for each of three jobs. To confirm that every golden connector standard file has been read and loaded, they run `/load-standards`. To check connector code for quality and standards compliance, they run `/connector-review`. Producing a planning document for a new connector, with source system research, entity mapping and architecture design, is done by `/connector-planning`.